A developer running a translation service already holds an administrative key for the organization and has used it in Terraform to create workspaces. Now he plans to add machine identities and keyless pipeline sign-in with the same key.

An Admin API key doesn't stretch that far. Among the main organization types in the Anthropic Terraform provider (`anthropics/anthropic`, in beta) on the Claude API, it covers three: `anthropic_workspace`, `anthropic_workspace_member` and `anthropic_external_key`. It leaves out `anthropic_service_account`, `anthropic_workspace_service_account`, `anthropic_federation_issuer`, `anthropic_federation_rule` and `anthropic_federation_rule_workspace`.

Those service account and federation types call for a credential with the `org:admin` scope. At a terminal, an organization admin signs in with `ant auth login --profile admin --scope org:admin --base-url https://api.anthropic.com`. A pipeline uses a federation rule with `org:admin`, which only the Claude Console can create.